Avoiding the complexity of traditional job board filters is what one Claude Marketplace listing says it offers to people hunting for tech work. In place of filters, the job seeker states a request in everyday language, adjusts the criteria as the chat goes on, and moves from there to real openings. This conversational approach is how the Dice listing describes searching for jobs from within Claude.